The `prefix_mismatch_behavior` field, inside `thinking.block_binding`, opts a single Claude Messages API request into enforcement of preserved thinking, the check that replayed `thinking` blocks match the conversation that produced them. It works together with the `thinking-binding-controls-2026-08-01` beta header. The header on its own enforces nothing, so this field is what to set when measuring the cost of enforcement.

```json
"thinking": {"type": "adaptive", "block_binding": {"prefix_mismatch_behavior": "drop_block"}}
```